The `ant` CLI handles Claude Managed Agents memory stores through commands of the form below. A memory store (ID prefix `memstore_`) is a workspace-scoped collection of small text documents that persists across agent sessions, and the feature is in public beta. The commands give a command-line route to a resource that is also reachable through `client.beta.memory_stores.*` in the Python SDK and `/v1/memory_stores` over raw HTTP.

```
ant beta:memory-stores ...
```